**An outdated Claude Code build on a machine configured for gateway login**

A Claude Code installation that predates Cloud gateway support can't use a Claude apps gateway, even on a machine whose managed settings (configuration pushed by an administrator) already set up gateway login. Have the developer move to a release with that support. The sign of this mismatch appears when Claude Code starts, in the line `Gateway login is configured in managed settings, but this Claude Code build does not include Cloud gateway support.`